Leandro manages a fleet of Claude Code self-hosted runners that are already serving sessions. The new proxy VM passed its checks this morning, and he is tempted to give every runner its address right away and tighten the network later.

With the self-hosted Agent Proxy (public beta), existing runners move over only when he switches them to the runner egress rule, which sets what a runner can reach. The time before that switch is for preparation:

- Prepare a runner image that trusts the proxy's certificate authorities (CAs), along with the settings that runners need behind the proxy.
- Review the paths around the proxy that sessions keep, and the git and GitHub limits.
- Review what Anthropic receives, and how to limit it, before sessions send traffic.